Incremental prompt caching in the Claude API moves the `cache_control` breakpoint to the newest user message on every turn of a conversation. With this setup, a turn's cache read equals the previous turn's cache read plus the previous turn's cache write. The Claude Cookbook example of August 14, 2024, on `claude-sonnet-4-5`, followed that rule: turn 2 read 187,360 tokens and wrote 36, turn 3 read 187,396 and wrote 258, and turn 4 read 187,654.